Get Chat Project Usage can return names for project IDs that start with `claude_proj_`, as seen in reports from the Usage and Cost Analytics API on Claude Platform (beta, header `analytics-usage-cost-2026-08-24`). It leaves out any project that had no chat activity between `starting_date` and `ending_date`. If the project had chat activity at some other time, widening the range can bring back its name. January 1, 2026 is the earliest date on which the range can start.